**Turn picker and folded files in the `/diff` pane**

Claude Code's `/diff` pane includes a picker that shows one earlier turn's edits in place of the working tree, read from the session's messages. It lists 63 turns at most, in pages. Files that changed before the session started, along with noise (lockfiles, generated files and test files), are listed apart and folded until asked for. Where the session has no git repository, `/diff` says so and opens nothing, though it still closes a pane that is open.